A developer who pre-allows `bitbucket.org` for Claude Code's sandboxed commands hasn't pre-allowed Bitbucket Cloud's SSH host, `ssh.bitbucket.org`. A plain domain covers only the host it spells out and none of the hosts beneath it. Covering a parent domain plus its subdomains means listing the pair, such as `example.com` together with `*.example.com`. Both entries go in the `sandbox.network.allowedDomains` array of a settings file.